**A stored byte limit that waits for content mode**

A telemetry destination can show a per-span byte limit for content even while its trace mode is `metadata_only`. The destination retains the number in that mode, and the limit takes effect once the mode is `content`. In the `anthropic_telemetry_destinations` data source of the Anthropic Terraform provider, the mode is `items.traces.content_mode` and the retained limit is `items.traces.max_content_bytes`.

```
items.traces.content_mode
items.traces.max_content_bytes
```